Failures from a Claude call in a Swift app fall into three groups that lead to different product flows: a credential problem, an error shaped by Apple's framework, and whatever remains. Claude for Foundation Models (beta; APIs might change) recommends one clause per group. The remainder group holds transport errors, other API errors and other `ClaudeError` cases. Framework-shaped errors, namely rate limits, timeouts, guardrails, decoding and `.contextSizeExceeded`, match `LanguageModelError`. The credential problem matches `ClaudeError.missingCredential`.

```swift
do {
  let response = try await session.respond(to: "Plan a trip to Tokyo.")
  print(response.content)
} catch ClaudeError.missingCredential {
  // Ask for a Developer API key.
} catch let error as LanguageModelError {
  // Rate limits, timeouts, guardrails, `.contextSizeExceeded`, decoding.
} catch {
  // Other `ClaudeError` cases, other API errors, transport errors.
}
```